# Worked example: one MCP App, four different Artifacts pages

Mara builds Example Studio, an MCP App on a remote server, and marks its `open_studio` tool as a global entry point, so that Claude can list the app on the **Artifacts** page (claude.ai/artifacts) for people to open without asking. Her tool omits `_meta.ui.visibility`. That meets the visibility condition: the field must be either absent or contain `model`, so that Claude can call the tool. The server also has a Community listing in the directory.

Assume all four people below have the unified Claude experience, which combines chat and Cowork, and belong to an organization with access to entry points.

**Mara** added the server by URL and sees the app. The entry point stays on that connector despite the Community listing.

**Dev** installed the connector from the Community listing and has no entry point. For connectors installed that way, Claude shows no apps on the **Artifacts** page or in the sidebar, and pinned apps are not exempt. What Mara saw while testing did not predict his result.

**Ines** added the server by URL and connected it, then set `open_studio` to **Blocked**. Her page doesn't list the app. She would get the same result if she had turned the connector off or never connected it, because each user must have the connector connected and turned on, with the tool unblocked.

**Tom** also added the server by URL and connected it, and the tool's permission is **Needs approval**. Claude can still list the app for him, since that permission doesn't prevent listing the way **Blocked** does. He may be asked for approval before the app's view opens.